**Source conditions in the key policy: keep `aws:SourceArn`, drop `aws:SourceAccount`**

`aws:SourceArn` stays and `aws:SourceAccount` goes in a key policy for customer-managed encryption keys (CMEK) on Claude Platform on AWS. Never delete `aws:SourceArn`. If the policy doesn't list workspaces, check that the condition matches the ARN of the workspace you're attaching to. As for `aws:SourceAccount`, take it out of both service principal statements. The reason is that the calls Anthropic makes to your key include the source ARN and no source account.